A museum's digital archivist inherited an automated agent that begins every session by looking at a picture embedded directly in its opening message. She wants her Terraform output to show whether that picture is a PNG or a JPEG.

The `anthropic_beta_deployment` data source in the Anthropic Terraform provider (`anthropics/anthropic`, in public beta) exposes this. A deployment is a configured instance of an agent, and its `initial_events` are sent to each session immediately after creation. An embedded picture appears under `initial_events.user_message.content.image.source.base64`, which has two read-only String attributes. `data` holds the base64-encoded image data, and `media_type` gives the MIME type, for example "image/png", "image/jpeg", "image/gif" or "image/webp". If the first event is a user message that opens with such an image, she reads it this way:

```hcl
data "anthropic_beta_deployment" "catalog" {
  deployment_id = var.deployment_id
}

output "image_type" {
  value = data.anthropic_beta_deployment.catalog.initial_events[0].user_message.content[0].image.source.base64.media_type
}
```